AdWhispr Ads, a plugin for Claude that researches competitor ads and launches campaigns, lists a set of named tools. Among them are `find_competitors`, `compare_brands`, `get_brand_ads`, `get_brand_stats`, and `generate_brief`. The list also includes `add_brand`, `get_my_brand`, and `clear_my_brand`, together with `add_product`, `list_my_products`, `remove_product`, and `list_my_creatives`.